**`display_name` on an RBAC Role**

`display_name` is the string field that holds the name of an RBAC Role in the Claude API's RBAC Roles API, which is available to Claude Enterprise organizations only. For a built-in role, one provisioned by Anthropic, the value is Anthropic's name for the access that the role grants. Anthropic may change that name. A system that needs a lasting reference to a role should therefore store the role's `id`, not its `display_name`.